**Once I've tagged Claude in Slack and a coding session starts, can I follow along in the thread, or do I have to go looking for the result?**

You can follow it in the thread. As a Claude Code session started from Slack progresses, Claude posts status updates back to your Slack thread. When the session is complete, the thread gives you two links. One goes to the full session, where you can review the changes that were made. The other is a direct link to open a pull request. Anthropic described this flow when it announced the Claude Code and Slack integration on December 8, 2025, in beta as a research preview.